Analyses that generate hypotheses and are not powered, such as correlative studies, mechanistic biomarkers or sub-group analyses, must carry a clear label when Claude drafts a protocol with Anthropic's clinical-trial-protocol skill (anthropics/healthcare): they are marked as exploratory objectives. Measures such as safety, quality of life, biomarkers or further efficacy outcomes are handled another way, each with a defined timing and a reason for its choice, and these are entered as secondary endpoints in the Objectives and Endpoints table.